A QA engineer on a customer-support chatbot has written a loop that replays thousands of old tickets through the prerelease app. The requests are billed to a colleague's organization, and he assumes nothing is charged because the app isn't public yet.

That assumption is wrong for Linked billing, the Claude Platform OAuth beta feature that lets an organization link to an app and pay for requests billed to it. Testing uses real money. Anthropic charges each test user's organization for the requests the app bills to it, just as it would charge any customer.

Before running the loop, he should tell the colleague that the organization will be charged and trim the replay to the tickets he needs. While the app isn't live, the person linking must also set a monthly spend cap of $50 USD or less.